**`skills.anthropic.skill_id` and `skills.custom.skill_id`**

These two String attributes of the `anthropic_beta_agent` resource in the Anthropic Terraform provider share a name but hold different kinds of value. `skills.anthropic.skill_id` is the identifier of an Anthropic skill, for example "xlsx". `skills.custom.skill_id` is the tagged ID of a custom skill, a value such as "skill_01XJ5...", shown here in abbreviated form.

```terraform
skills = [
  { anthropic = { skill_id = "xlsx" } },
  { custom = { skill_id = "skill_01XJ5..." } },
]
```